# How to switch Claude Approvals from observe mode to enforcement

These steps apply to a GitHub repository whose Claude Approvals policy, `.claude/approvals.yml`, contains `mode: observe`. Claude Approvals is the pull request check that reports who still has to approve. Step 3 needs admin access to the repository, and a private repository also needs a paid GitHub plan.

**1. Delete `mode: observe` and merge the change.** From this point, an open pull request can still carry a check that GitHub counts as passing. Keep open pull requests out of the merge queue until step 2 has been done on them.

**2. Rerun Approvals.** Wait five minutes after the merge. Find each open pull request whose check title begins with **(observe mode)** or **Observe mode ended**, and comment:

```text
@claude approvals rerun
```

If the pull request comes from a fork, read the change before commenting, and add the full SHA of the latest commit.

**3. Require the check in GitHub.** For the default branch and every other branch that the check should gate, require status checks to pass and add **Claude Approvals**. Choose the Claude app that reported the check as its source. Do this only where the default branch has a root policy file, or where a rule in your organization policy matches the repository. Anywhere else, a required check can block merges.

**4. Confirm that a merge is blocked.** Both starter policies ask for two people on a change under `.claude/`, so open a pull request that edits a file there. The finished check is titled **Waiting on human review from any person (1/2)**, and GitHub's merge box shows it as required.

Approvals later evaluates some of the pull requests that you skipped in step 2, and that can start billed runs.